Three questions come up when turning an owner's manual routine into a reusable skill, and each has its own file. How to understand the whole task without interrogating the owner is handled in `reference/capture.md`. How to structure the skill, write its frontmatter and place approval gates is handled in `reference/skill_authoring.md`. Which failure modes lead to a skill nobody uses is handled in `reference/gotchas.md`. Together they are the reference files of `build-agent`, a skill in Anthropic's Small Business plugin.